Blocking certain domains and disabling web fetch entirely both became admin choices for a Claude organization on October 20, 2026. Allowed or blocked domains could be set while web fetch stayed on. Disabling it had visible results: agents in Claude Managed Agents sessions got an error result from `web_fetch` calls, and any Messages API request with the web fetch tool included was rejected with a 400 error. Organization admins find these controls in the Claude Console, on the **Capabilities** page.